**Logging a run versus rebuilding a training plan**

Most messages to a marathon coaching chat on the Claude API are simple, such as recording today's mileage. A few ask for sixteen weeks to be rearranged. Testing effort levels gave a mixed curve: the lower setting handled routine messages and failed on plan rebuilds.

Varying effort between user turns suits this result. Routine turns run at the lower setting, and effort rises only for turns that need it. Use the per-message form of effort, which keeps the cached prefix; changing top-level effort mid-session invalidates the cache. The per-message form is not accepted everywhere, so check where it works, when a change takes effect and how long it holds.

Something must identify the hard turns. If the app has a "rebuild plan" action, the task type is already known. Otherwise a classifier decides, and its cost and mistakes count. Validate the setup on the eval.